Tool use, the Claude API feature in which Claude requests an operation and application code or Anthropic's servers run it, suits tasks that text alone cannot accomplish. Four kinds qualify. The first is an action with side effects, such as writing a file. The second is fresh or external data, such as current prices. The third is structured output whose shape is guaranteed by a schema. The fourth is a call into an existing system, for example a database, an internal API or a filesystem.